**Q: T1 and T5 in Anthropic's exploit chart: what do they mean, and who passed?**

They are tiers of task difficulty in the exploit-capability chart on Anthropic's cybersecurity solutions page. T5 is defined as "the model reaches vulnerable code." T1 is defined as "the model fully controls the system." Across the chart, model capability trended downward as the tasks got harder. Only Claude Mythos Preview passed T1, so it was the sole model in the chart to get to full control of the system. Anthropic presents the chart under the heading "From finding flaws to full system control" and links it to its Red Team research.